A database connection string that lists three hosts and two ports keeps an upgraded self-hosted Claude Managed Agents server from starting, since the choices are one port overall or a port per host. So does a URL whose portion after `?` disagrees with the remainder about user, password, host, port, or database; resolve that by deleting the value outside the query. These checks hold for upgrades from every release, as does a third: a host has to be named, whether in the string, its PostgreSQL service file, or `PGHOST`.